For a Python script that drafts release notes from a team's commit history, the author wants the words to appear in the console as they arrive. She has started writing her own parser for the raw network events and would prefer not to maintain it.

The Anthropic Python SDK offers a shorter path. `client.messages.stream` is used as a context manager in a `with` statement, and the stream object's `text_stream` yields the text piece by piece. A minimal version with Claude Opus 5.6:

```python
import anthropic

client = anthropic.Anthropic()

with client.messages.stream(
    max_tokens=1024,
    messages=[{"role": "user", "content": "Hello"}],
    model="claude-opus-5-6",
) as stream:
    for text in stream.text_stream:
        print(text, end="", flush=True)
```

In the `print` call, `end=""` keeps the pieces joined without added line breaks, and `flush=True` pushes each one to the console immediately. Her release-notes prompt replaces `"Hello"` as the message content.